**What actually changed about streaming between the first Claude API version and `2023-06-01`?**

Version `2023-06-01` brought a new format for streaming server-sent events (SSE), with three differences from `2023-01-01`.

First, completions became incremental. Each piece carried only the new text, where the earlier format repeated everything so far:

```
Before:     " Hello", " Hello my", " Hello my name"
2023-06-01: " Hello", " my", " name"
```

A client therefore appends each piece to what it already has.

Second, all events became named events rather than data-only events. In SSE terms, a named event includes an event name, and a data-only event carries just data.

Third, the `data: [DONE]` event was removed as unnecessary, so a reader should not wait for it.